Emails that contain action items can become tasks in the design proposed for the email agent demo in anthropics/claude-agent-sdk-demos, where `task-extractor-listener.ts` does the extraction. The state begins as `{ tasks: [], columns: { todo: [], in_progress: [], done: [] } }` and can be viewed as a drag-and-drop Kanban board, an Eisenhower matrix or a Gantt-style timeline. Actions create a task, move it between columns, change its priority and mark it done. In the UI State and Components Specification, a design spec with TypeScript examples, this use case is the Task Board, state ID `task_board`.